**Q: Our team is about to add a batch of hookify rules and I'd like them to be consistent. Is there a convention for what to call each one?**

There is. Every hookify rule has a required `name` field in its YAML frontmatter, and it serves as the rule's unique identifier. The writing-hookify-rules skill in Anthropic's hookify plugin recommends kebab-case, meaning lowercase words joined by hyphens. It also says the name should be descriptive and action-oriented, and should start with a verb such as warn, prevent, block, require or check.

The skill's two examples are `warn-dangerous-rm` and `block-console-log`. In a rule file the field looks like this:

```yaml
name: warn-dangerous-rm
```